A database administrator finds that with two ordinary settings enabled, the permission check in an in-house service still executes but passes every request. Neither setting claims to turn permissions off, and he wants to know how to classify the problem.

It fits the first finding class of the Configuration Interaction Audit, stage 3 of the attack-surface-analysis skill in the Claude Security plugin for Claude Code. The class is called implicit disabling combinations. It covers an assignment of two or more options, none of them a self-describing disable switch for the affected feature, under which a security-relevant feature fails in one of three ways. The feature does not run, it runs vacuously, or it is bypassed by an alternate path. Running vacuously means the check executes but is made trivially true, which matches the administrator's case.